# Pull request: build request bodies for the inventory agent's message thread

This change moves the inventory agent's tool loop to message threads, a beta feature of the Claude Messages API that stores the conversation on the server for a short time. It adds two Python functions that build JSON bodies for `POST /v1/messages`. The HTTP layer sends the beta header `message-threads-2026-08-12` with both.

```python
def create_body(history):
    return {
        "model": MODEL,
        "max_tokens": 2048,
        "system": SYSTEM_PROMPT,
        "tools": TOOLS,
        "messages": history,
        "thread": {"type": "create"},
    }

def continue_body(tool_result_blocks, last_id):
    return {
        "model": MODEL,
        "max_tokens": 2048,
        "messages": [{"role": "user", "content": tool_result_blocks}],
        "thread": {"type": "continue", "previous_message_id": last_id},
    }
```

**Why two functions.** A shared builder with optional arguments tended to emit `"tools": null`. On a continue request, the mere presence of `system` or `tools` is a 400, whatever the value. Separate functions keep those keys out altogether.

**`create_body`.** This is our old stateless body with the `thread` field added. After it succeeds, the API holds the conversation and Claude's reply under the response `id`, which the loop saves as `last_id`. A replay, meaning a resend of our full history after the API loses a thread, is also a create request, so it reuses this function and gets `system` and `tools` again.

**`continue_body`.** When Claude answers with `tool_use`, the loop runs the tools and sends one `user` message with the matching `tool_result` blocks. The old loop placed Claude's `tool_use` response ahead of those results in the request. That step is gone, since the thread already contains the response and starting a continue request with it returns an error. The loop still appends that response to the local `history` list.